**Q: I hop between a dozen repos. Do I really have to copy my Claude Code skill into each one?**

No. Make it a personal skill, which is available across all your projects on that machine, though not in Cowork or cloud sessions. Personal skills live in the personal skills folder, `~/.claude/skills/`, with one directory per skill.

For a skill called `summarize-changes`, create the directory first:

```bash
mkdir -p ~/.claude/skills/summarize-changes
```

Then save the skill's frontmatter and instructions as `~/.claude/skills/summarize-changes/SKILL.md`. Unless the frontmatter sets a `name`, the directory name becomes the command, so you invoke this one in Claude Code by typing `/summarize-changes`.